Removing the need for human intervention in agent recovery takes three mechanisms in Anthropic's account: automatic restart when an agent fails, circuit breakers that isolate failing components, and automatic provisioning of replacement agents when recovery does not succeed. Anthropic cautions that this automation is no help to an organization that cannot reliably roll back to a known-good state. The capability, called self-healing systems with automatic remediation, belongs to Advanced, the highest of three tiers in the guide "Zero Trust for AI agents."